The Compliance API can present activity from Claude Enterprise and from a Claude API organization in a single feed. This option applies to organizations that already use the Compliance API for Claude Enterprise. They can add their Claude API organization to the same parent organization and then filter activity across both. Anthropic described the arrangement on March 30, 2026, when it announced the API's availability on the Claude Platform.